`setMaxThinkingTokens()` on the TypeScript Agent SDK's `Query` object (the value `query()` returns) changes the maximum number of thinking tokens. It is deprecated, and the `thinking` option is the replacement. The parameter accepts a number or `null`. A `null` argument undoes any earlier calls to the method and restores whichever `thinking` or `maxThinkingTokens` option the session was started with.

```typescript
setMaxThinkingTokens(maxThinkingTokens: number | null): Promise<void>;
```